**Q: A teammate told me I can stop typing `/reload-plugins` every time I turn a Claude Code plugin on or off. Is she right?**

She is, as long as you are on Claude Code 2.1.268 or later and use the `/plugin` menu. Since that version, installing, enabling or disabling a plugin there takes effect when you close the menu, so `/reload-plugins` is no longer needed afterwards.

The VS Code extension received a similar change in the same release. Its Manage plugins dialog applies installs, enables, disables and uninstalls to sessions that are already open, and no restart is required.